A request from the `ant` CLI can end up somewhere other than Amazon Bedrock even when a Bedrock region is set. The cause is a setting that takes precedence over the region: an `ant` profile (`--profile` or `ANTHROPIC_PROFILE`), `ANTHROPIC_API_KEY`, `ANTHROPIC_AUTH_TOKEN`, Workload Identity Federation variables, or another cloud platform's settings. With those unset, and the data retention requirement of Claude Opus 5.6 (a Covered Model) met, this command reaches Bedrock:

```bash
AWS_BEARER_TOKEN_BEDROCK="your-bearer-token" ANTHROPIC_BEDROCK_REGION=us-west-2 \
  ant messages create --model us.anthropic.claude-opus-5-6 --max-tokens 1024 \
  --message '{role: user, content: "Hello!"}'
```

It skips the default AWS credential chain because a bearer token is present in `AWS_BEARER_TOKEN_BEDROCK`.